A user asks for a changelog update while Claude is still running tests in an agentic loop on the Claude Messages API. The application can pass that along without restarting the turn: it waits for the tool results, sends them in the usual `user` message, and places the follow-up directly after, ahead of Claude's next turn. On supporting models other than Claude Sonnet 5.5 and Claude Haiku 5.5, the carrier is a mid-conversation system message.

```json
{
  "role": "system",
  "content": "The user sent the following message while you were working: also update the changelog before you finish."
}
```